# Migration note: adapting a direct-call tool loop to programmatic tool calling

A tool loop written for ordinary client-side calls on the Claude API needs three checks before it serves programmatic tool calling, the feature in which Claude writes a script that calls your tools from inside a code execution container. The feature requires the code execution tool at version `code_execution_20260120` or later.

**Check 1: text after the results.** With regular client-side calls, a reply may carry text after its `tool_result` blocks, and a loop may use that room for a follow-up question. While a programmatic call is waiting, that room is gone, and the message can hold `tool_result` blocks and nothing else. This reply is invalid:

```json
{
  "role": "user",
  "content": [
    {
      "type": "tool_result",
      "tool_use_id": "toolu_01",
      "content": "[{\"customer_id\": \"C1\", \"revenue\": 45000}]"
    },
    { "type": "text", "text": "What should I do next?" }
  ]
}
```

Deleting the final `text` block, so that the `content` array keeps only the result for `toolu_01`, makes it valid.

**Check 2: what sits inside each result.** The `content` field of a `tool_result` that answers a script must be a plain string or `text` blocks. Search your handlers for any that build image blocks, document blocks or another non-text type, because those are rejected for programmatic calls.

**Check 3: rate-limit accounting.** A loop that budgets by model turn will undercount. Programmatic calls share the rate limits of regular tool calls, and every call that the script makes is counted separately. A script that queries 30 customer records in one code execution counts as 30 tool calls against those limits, not one.